**Why legal-builder-hub tracks verification dates instead of commits**

A legal skill that ships copies of regulations has an aging problem that version control cannot see. The freshness guide for legal-builder-hub, the community skill plugin in Anthropic's claude-for-legal repository, describes the failure: a skill last touched two years ago can keep shipping a retired regulation, and byte-identical files look current to a commit-based updater forever. The guide also places the harm in time. It lands when the user invokes the skill and relies on stale content, not at install, when the user read a warning that has since been forgotten.

The hub's answer is a frontmatter field named `last_verified`, which records something other than the last edit or the last commit. It is the last time the author opened the URLs listed in the skill's `verified_against` field and confirmed that the bundled references still reflect what those sources say. If a bundled PDF holds an old version of 16 CFR 312 while the current eCFR shows different text, the verification has failed. The author then updates the references and pushes a new commit, or changes `last_verified` only after the references match again.

Three hub components act on this date. The skill-installer checks `last_verified` against `freshness_window`, the author's statement of how long a verification holds, before executing, and it surfaces a warning before running a skill that is past its window. The auto-updater treats a stale `last_verified` as a trigger for re-verification even when the git SHA hasn't changed. The skills-qa review rates a skill with bundled `references/` and no `last_verified` as "Some Concern".

Omitting the freshness fields does not avoid scrutiny. The hub flags such a skill as "freshness unknown" and warns the user at install and again at invocation.